**The server crashed before it saved the tokens**

A homeowners' association finished approving a meeting-minutes summarizer, and the app's server ran out of memory just after trading the authorization code for tokens. Nothing from the reply reached the database.

This is one of the lost-credential cases in Linked billing, the Claude Platform OAuth feature (beta) that lets requests bill a customer's own Claude organization. The association approved `offline_access`, so its connection has a refresh token even though the app never stored it. For such a connection, the remedy is to link the customer again: unlink, then have them approve anew.

Three situations call for this same remedy:

* The code exchange's response was lost, as happened here.
* The refresh token was lost.
* The refresh token leaked.

Billing through the connection stops from the unlink until the new code exchange succeeds.